A Managed Agents advisor, the model consulted mid-turn for strategic guidance in Claude Managed Agents (beta), stands apart from the roster of agents that a coordinator delegates to. It functions with subagents or with none, and it never belongs in `subagents.predefined_agents` or `workflows.predefined_agents`. The coordinator's `list_agents` tool leaves it out, and `send_to_agent` has no way to reach it. Roster agents cannot consult it either, since that ability belongs to the session's primary thread alone.